Elena is building an internal admin panel for a game studio. The panel should let teammates manage revisions of the skills the studio keeps in the Claude API, and she needs to know how many operations to wire up and where each one points.

The Claude API has four skill version endpoints, spread over two paths:

```
POST   /v1/skills/{skill_id}/versions
GET    /v1/skills/{skill_id}/versions
GET    /v1/skills/{skill_id}/versions/{version}
DELETE /v1/skills/{skill_id}/versions/{version}
```

In order, these are Create Skill Version, List Skill Versions, Get Skill Version and Delete Skill Version. Create and list share the shorter path and take only the `skill_id` path parameter. Get and delete act on one version, so their path adds `version`. Elena can therefore write two path builders and select the operation by HTTP method. GET appears on both paths, listing versions on the shorter one and retrieving a single version on the longer one.